**`executor_class=`**

`executor_class=` is an argument in anthropics/commerce-agents that takes a subclass of the role's executor, `ShoppingToolExecutor` for shopping or `MerchantToolExecutor` for merchants. The executor is the class that every tool call runs through. The argument is accepted by `ShoppingAgent` and `MerchantAgent`, by the Agent SDK toolsets, and by `build_server` in the MCP servers. A deployment uses it to supply its own `domain_error` mapping or its own wording of results.